The fund-health rules of Anthropic's Claude for Financial Advisors plugin control how Claude phrases a fund-health flag, which is a health flag that a connected platform returns on a fund held in a portfolio. The instruction reads: "Word a flag as something to discuss, never as a move on the holding (review, swap, trim, sell)." A flagged fund is therefore presented as a topic for discussion, and the flag does not become a step to take on that fund.